An operations manager at a small design agency handles software accounts alongside her other duties. A colleague mentions that Claude Code has gained a way to limit effort, and she wants to know whether the news is meant for someone in her role and for the agency's kind of account.

The claude.com changelog entry "Admins can now cap the effort level in Claude Code" carries labels for both questions. Its department is IT and admins, and its listed account types are Team, Enterprise and API. The agency is on a Team account and she acts as its admin, so the entry is addressed to her. The feature it describes is the `maxEffortLevel` setting, which caps the effort level to keep spend predictable. She can set it at the top level of the settings or per model under `modelSettings`.